# Design note: channel names decide what reaches your runners in Claude Tag

A Claude Tag channel rule can send Claude's new sessions to a self-hosted environment for every Slack channel whose name fits a pattern. Because the rule matches names, the people who control names also influence where sessions run.

**Who can enter the pattern.** Anyone able to create or rename a channel can give it a matching name, and Claude's new sessions there can then start on your runners. Choose an environment that any channel the rule covers could safely use. For a rule that applies to all workspaces, that set includes channels in every connected workspace.

**Isolation between sessions.** Run each session in its own fresh container or VM. This keeps the sessions of one channel from reading the transcripts and memory of another.

**Pattern width.** A prefix pattern should carry its separator. The pattern `inc-*` matches `inc-1234`, but `inc*` also catches `incoming-leads`, which would send an unrelated channel's sessions to the incident runners.

**Timing of changes.** The environment is applied when a session starts. A session that is already running stays on the environment it began with, so choosing an environment on a rule doesn't move work in progress. Renaming follows the same logic: new sessions in the renamed channel obey the rules that match the new name.

**Lifetime of the environment.** Matching channels depend on the environment staying available. If it is later deleted or limited to some members, new sessions can't start in the channels that use it, and a warning appears on the rule's page. An Owner of the Claude organization restores service by choosing another environment or **Inherit** there.